Say a company offering Enterprise Frontier Safeguards (EFS) on Claude Platform wants to use a customer's key, an optional arrangement that works with the company's own key too. Access to customer-managed keys can lag by a day, so key registration and workspace creation both have to wait. When a day passes with no change, the account team or support is the place to turn. The sign to go ahead is **Encryption keys** appearing under **Organization** at platform.claude.com/data-controls/retention, the Claude Console's Data retention page.